# Advice column: "Can I keep the report builder in my repo?"

*I evaluate my Claude app with the Claude API skill. A colleague has a copy of `build-report.mjs`, the full eval viewer, and my skill directory lacks it. Dropping it into the project and running it from there seems harmless. Is it?*

Leave it out. The skill's rule is to look in one place, the extracted skill directory, which is shown as "Base directory for this skill" when the skill loads. If `shared/evals/report/build-report.mjs` exists there next to the lite builder, it is used. If it does not, the lite builder runs. A `build-report.mjs` that turned up anywhere else, including one copied into your project, must not be executed.

The reasoning concerns how builders run. Each round, the builder executes unattended under approval you gave earlier. A file in your working directory can be written silently. The skill directory is outside the project, where a write still has to pass a permission prompt.

These lines apply the rule. Stay in your project and spell out the base directory without using `cd`, since the script paths are relative to the skill and the flow directory is relative to the project. `bun` works in place of `node`.

```bash
R="<base directory>/shared/evals/report"
B="$R/build-report.mjs"; [ -f "$B" ] || B="$R/build-report-lite.mjs"
node "$B" .claude/hillclimb/<flow>/
```

In your case the fallback is `build-report-lite.mjs`, which is always extracted with the skill. You get one static `report.html` with a summary per variant, a link to every trace file, and a sortable per-case table showing the primary metric per variant, split, tags and prompt. It inlines no transcripts and draws no charts.